Tomás is drawing an inventory of his company's Anthropic integrations, with one column per workspace. One event receiver, returned from a path starting with `/v1/organizations/webhooks`, doesn't seem to fit under any team's column, and he wonders where to file it.

It belongs at the top of his chart. In the Claude API, that object is a `BetaOrganizationWebhookEndpoint`: a webhook endpoint, meaning a destination that event deliveries are sent to, owned by the organization itself rather than by one of its workspaces. Tomás edits it with `POST /v1/organizations/webhooks/{webhook_endpoint_id}`, which returns the same object type.

Organization webhook endpoints are in beta. Calls need the header `anthropic-beta: webhooks-2026-10-07`, Anthropic has to turn the feature on for the organization, and organizations with HIPAA readiness enabled cannot use it.